**Buffered default versus eager mode for the same broken parameter**

The buffered default of the Claude API holds a tool parameter until it is fully generated. If the model produced broken JSON for that parameter, the server would deliver it as a single string value. With `eager_input_streaming: true`, the same broken content streams out in fragments and the client has to detect the problem. The defect exists in both modes; eager streaming changes where it surfaces and is not what created it.